A museum's collections team keeps catalog records behind an internal MCP (Model Context Protocol) server with a tool named `read`. The developer connecting it to a Claude agent suspects a clash and considers renaming it `mcp__read` to show where it came from.

Neither name is allowed in Claude Managed Agents (beta). When a self-hosted sandbox worker wraps an MCP server, each server tool is declared on the agent as a custom tool, meaning one the developer's code runs. A custom tool's `name` cannot match a built-in agent tool such as `bash` or `read`. The prefixes `mcp__` and `ant__` are reserved as well.

Because the SDK's MCP helpers preserve the server's names, the developer has to do the renaming. Something like `catalog_read` avoids the built-in names and both reserved prefixes, and it fits the permitted characters: letters, digits, underscores, and hyphens.